Ingrid administers several repositories and prefers keeping Claude's configuration in a JSON file rather than in long strings of command-line flags. She wants certain of Claude Code's own built-in tools approved in advance for her GitHub workflows, and she'd like that approval to live in the file.

The Claude Code GitHub Action, which runs Claude Code in repository workflows, supports this through its `settings` input. That input takes Claude Code settings either as a JSON string or as a path to a settings JSON file. To pre-approve built-in tools through settings, Ingrid adds a `permissions.allow` rule to what she passes in `settings`, under `with:` in the `anthropics/claude-code-action` step. The command-line route also exists: `--allowedTools` in the `claude_args` input takes a comma-separated list of tools to pre-approve.